**Dynamic workflows need a decision from the operator**

Dynamic workflows, which are in beta, execute scripts from your agents inside the self-hosted Claude Managed Agents server. The default state is on, so a server has the feature enabled until someone turns it off. Since leaving the default alone amounts to accepting it, decide deliberately whether to keep dynamic workflows on for your installation.